Kenji copied an address from his browser while viewing a subfolder of his team's plugin repository, pasted it into a marketplace check for claude.ai, and got a 400 back.

The check is Validate Plugin Marketplace Repository (`POST /v1/organizations/plugin_marketplaces/validate_repository`). Its required `repository_url` body parameter is the `https://` URL of a public github.com repository that holds the marketplace, and it must name exactly `owner/repo`. A trailing `.git` or `/` is accepted. This form works:

```json
{"repository_url": "https://github.com/example-org/example-marketplace"}
```

A 400 also results from a URL longer than 2,048 characters, one on another host or scheme, one with a port other than 443 or 80, or one with credentials in it. A private or missing repository is handled differently: it is reported in the response and not refused.

Only Claude Enterprise organizations have this Plugins API endpoint; Claude Platform (Claude Console) organizations and those with HIPAA readiness enabled do not.